During an audit of a finished rollout, Kenji finds a few computers that moved from Claude Desktop on a cloud provider to Claude Enterprise while running old versions. They left no record of the migration's outcome, and one user says her plugin marketplaces and project folders never appeared.

Updating Claude Desktop fixes part of this. A computer that migrated on a release earlier than 4.16336.0 writes the migration status file once it updates, provided the key `importThirdPartyHistoryIntoOrgUUID` is still deployed on it. Kenji should therefore leave that key in place while he pushes the update. If a computer migrated before 3.1623.0, the update also brings in plugin marketplaces. It does not, however, add folders to sessions and projects that were already migrated, so the update alone won't restore that user's missing folders.